Anthropic's Enterprise AI Transformation Guide for Life Sciences describes the cost of reviewing clinical trial protocols. Checking a protocol against regulatory guidance, eligibility criteria and endpoint definitions can, the guide says, take weeks and several specialist reviewers. It gives this burden as the background for recommending clinical trial protocol analysis with Claude as one of three strong first AI pilot projects.